**What a memory reorganization job costs and runs on in Claude Managed Agents**

Standard token rates apply when Claude Managed Agents reorganizes a memory store in an asynchronous job, and the totals can be read from `usage`. Progress is shown by a status of pending, running, completed, failed or canceled. During the research preview the job can use `claude-sonnet-4-6`, `claude-sonnet-5`, `claude-opus-4-7`, `claude-opus-4-8`, `claude-fable-5` or `claude-opus-5`. These terms describe the feature called Dreams.